**Notification and side-effect guidance for email-agent listeners**

`context.notify(message, options)` shows the user a notification from a listener, an event-driven TypeScript script in the Claude Agent SDK email-agent demo. The demo advises calling it only when something is truly important, setting an appropriate `priority` (`"low"`, `"normal"` or `"high"`), and providing relevant quick actions with notifications.

```typescript
await context.notify("Notification message", { priority: "high" });
```

It also warns listener authors to be mindful of side effects, since actions such as archiving and starring are permanent.